**Where the memo's header comes from**

The work-product header at the top of a vendor review memo depends on who is using the tool, so it cannot be fixed in advance. The user's role is stored under `## Who's using this`, and the header text sits under `## Outputs`, both in the plugin's configuration file:

```
~/.claude/plugins/config/claude-for-legal/commercial-legal/CLAUDE.md
```

Claude is told to put that header first when it assembles the memo, which is Step 6 of the `vendor-agreement-review` skill in the commercial-legal plugin of Anthropic's claude-for-legal repository.